Players in an online detective game question suspects whose replies Claude writes on the spot. Any pause breaks the scene, thousands of interrogations run at once, and the indie studio has a thin budget. The suspects still have to keep their alibis logically consistent.

Claude Haiku 4.5 was introduced for this mix of demands. It launched on October 15, 2025, as Anthropic's fastest and most intelligent Haiku model at the time, with near-frontier performance. Anthropic described it as ideal for real-time applications, high-volume processing, and cost-sensitive deployments requiring strong reasoning. The game touches each of those: live dialogue is real-time, the concurrent sessions are high-volume, and the budget and alibi logic call for low cost with strong reasoning. The "fastest and most intelligent" ranking compared Haiku models as of that October 2025 launch.